**Q: New here. My coworker asked Claude for something in our channel and I'd like to add to it. Am I allowed to jump in, or does only the original person get to steer?**

Go ahead and jump in. Claude Tag, the feature that places Claude in a channel of a team workspace like Slack, was built for collaboration. Anyone in the channel can build on an existing request, and anyone can give Claude something new to tackle. Claude also breaks tasks down into steps, so everyone can see its progress as it works, and you can look at where your coworker's request stands before you add to it. Claude Tag is offered for Team and Enterprise accounts.